**Using two sampling controls at once on Claude Opus 4.5**

Two sampling parameters can share a request to Claude Opus 4.5 with thinking off on Claude API version `2023-06-01`, provided one of them is `top_k`. The remaining pairing fails with a 400 error regardless of its values, defaults included. It fails on Opus 4.5, Haiku 4.5, Opus 4.6, Sonnet 4.6, Mythos Preview and every Claude 4.7 or later model. The forbidden pair is `temperature` with `top_p`.